Priya, a backend developer, opens a private one-to-one chat with Claude in Slack and asks it to pull together her notes and fix a small bug. Afterwards she wonders whose access was used and who paid.

She was using Claude Tag, which is Claude working in Slack for organizations on a Team or Enterprise plan. A one-to-one direct message (DM) has no channel to scope it to. Because Priya has connected a Claude account, the DM runs on that account: it uses her personal connectors, bills to her seat, and is attributed to her.

Pull requests are the exception. If Claude Tag opens one for the bug fix, the Claude GitHub App is its author, even from a DM. In that DM, the app can reach only repositories connected on Priya's own account.